**My teardown script for Claude Managed Agents removes the environment first and expects the sessions in it to go along. Will that order work in Ruby?**

It won't. An environment can be deleted only if no sessions reference it, so the environment call can't come first while sessions still point at it. Sessions have a delete method of their own, which takes the session ID:

```ruby
# Delete a session
client.beta.sessions.delete(session.id)

# Delete an environment (only if no sessions reference it)
client.beta.environments.delete(environment.id)
```

If some sessions need to stay, `client.beta.environments.archive(environment.id)` is the alternative: the environment becomes read-only and its existing sessions continue.